One request that says nothing about thinking can behave in three ways on the Claude API, and the model name decides which. Claude Opus 4.7 and Opus 4.8 answered such a request without thinking. Claude Opus 5 applies adaptive thinking, where the model chooses when and how much to think. Claude Opus 5.5, Opus 5.6 and Sonnet 5.6 always have thinking on. In the Anthropic C# SDK the omitted property is `Thinking`, and filling it with `ThinkingConfigAdaptive` gives the same mode as omitting it on Opus 5, Opus 5.5, Opus 5.6 and Sonnet 5.6.